**Can I give Claude more of a passing test log without it opening a file?**

*Our verbose build output exceeds the inline cutoff in Claude Code. I already have `BASH_MAX_OUTPUT_LENGTH` set. Is there something else?*

For valid Bash results, such as commands that exit 0, use the `bashOutputMaxChars` setting. Its value is the number of characters Claude receives inline, with a maximum of 128,000, compared with roughly 30,000 by default:

```json
{
  "bashOutputMaxChars": 100000
}
```

`BASH_MAX_OUTPUT_LENGTH` is the environment variable you raise for failed commands, outside cloud sessions. Since you have it set, note the precedence: when both are present, `bashOutputMaxChars` overrides the variable.